A product manager is designing a builder for shop owners who do not write code. He asks what an automated assistant must do when its users have no technical background to fall back on.

Anything faced this bar, as Anthropic's case study describes. Because the startup serves a non-technical audience, producing code was not enough. Its agent needed to handle complex workflows reliably, correct its own errors across long building sessions, and maintain quality throughout.

Co-founder Marcus Lowe said, "It was unclear how to go from simple tools to something much deeper." He named three model abilities that changed this: reliable instruction following, parallel tool-calling (invoking several tools at once), and consistent tool reliability. Once AI models reached that level, Lowe said, it became clear how Anything could support more complex product creation.